A media company tags news photos' captions with Claude Sonnet 4.5 in two services. The one that calls the Claude API stopped working after November 30, 2026. The one that goes through Amazon Bedrock (`bedrock-runtime`) keeps returning results, and the on-call engineer suspects a bug in one of them.

Both are behaving as expected. Claude Sonnet 4.5 was retired on Anthropic-operated platforms, including the Claude API, on November 30, 2026. Amazon Bedrock is partner-operated and sets its own schedule, and Claude Sonnet 4.5 is available on `bedrock-runtime` as a deprecated model. Deprecated means still functional but no longer recommended.

The Claude API service needs the recommended replacement, `claude-sonnet-5-6`. For the Bedrock service, the engineer should check the `bedrock-runtime` model table for the status and dates that apply there and plan its migration around them.